**Questions and answers on checking a fund administrator's NAV with Claude**

Anthropic's guide "The AI investment firm" lists checking the administrator's net asset value (NAV) among its main use cases for fund finance. These answers describe the process as the guide presents it.

*What gets reconciled, and by what?*
Code performs the reconciliation. It compares four things against the administrator's NAV: positions, prices, accruals, and fees.

*What happens when something does not match?*
A mismatch in the reconciliation is called a break. Agents take each break and propose a root cause for it.

*How are private holdings handled?*
For private holdings, agents put together the valuation support pack. The pack includes comparables and a memo.

*Who receives the valuation support pack?*
The agents assemble it for the valuation committee.

*Is there a check on capital-account statements?*
Yes. Claude ties each capital-account statement to the NAV pack, and it flags the mismatches.

*When does that check take place, and how many statements does it cover?*
It takes place before distribution, and it covers every capital-account statement.

*Does the guide give code, agents and Claude the same role?*
No. Code does the reconciling, agents propose root causes and assemble the valuation material, and Claude ties out the statements and flags what fails to match.